**Restarting a link attempt that went quiet**

When someone reappears in your product after being sent to link their Claude organization, and your redirect URI was never called, don't try to diagnose the reason. Claude Platform OAuth linked billing, currently in beta, gives your app the same silence whether the approval page was closed or the `request_uri` for that attempt was expired or already spent. What gets the person moving again is a fresh approval attempt, started with a new pushed authorization request.